A first-year teacher preparing a ninth-grade poem worries most about the wrong turns he cannot foresee and what to say when they happen. ELA plans from Anthropic's `k12-lesson-plan-creation` skill include a part for this, titled "Vocabulary & anticipated challenges."

It opens with 2–3 Tier 2 target words, each with a definition and its context in the text. It then lists 3 misconceptions specific to this text and task, drawn from the Learning Commons Knowledge Graph (a Claude connector for academic standards) or from training knowledge. Each misconception follows the same format: *What students do* / *Why it happens* / *Teacher move*. For his poem, he would read three likely errors tied to that poem and task, the reason behind each one, and the response to make in class.